**A customer's profile shows Enterprise Frontier Safeguards as `active`, so all its features are approved now, correct?**

Not necessarily. On a Claude API beta user profile, `programs.efs.status` is Anthropic's decision on the entity the profile represents. It is `pending` while the decision is awaited, `active` once Anthropic has approved the entity for the program, and `rejected` once Anthropic has declined the entity or removed it from the program.

An `active` status does not mean that any one feature is approved. Read the feature you need in `programs.efs.features`, for example `cmek` (customer-managed encryption keys) or `storage` (customer-owned storage). Retrieve the profile for this, because a list shows `efs` as `null`. The `programs` object is absent under `user-profiles-2026-09-04` and earlier beta headers.